Marcus builds data pipelines at a university lab. His picture of AI coding help is a tool that suggests the rest of a line as he types. Colleagues say things have changed, and he wants to know what differs in everyday work and how long setup takes.

Two topics in Anthropic's webinar "Claude Code in an Hour: A Developer's Intro" match his questions. The first is how Claude Code went from autocomplete to autonomous agent, and what that means for a developer's daily workflow. Claude Code takes on delegated work from the terminal, such as exploring codebases, running tests and fixing bugs.

The second topic is practical: how to get Claude Code installed and running in minutes, and how to give it the right context from day one. The session is on demand and intended for developers new to Claude Code.